**One tunnel, several servers, a hostname for each**

Several upstream MCP servers can share one Helm-installed tunnel on Claude Platform (MCP tunnels are in research preview), and each is told apart by its subdomain. A documentation server and a search server, for instance, would answer at `docs.<your-tunnel-domain>` and `search.<your-tunnel-domain>`, each followed by the path that particular server serves at. The sample server appears at `https://echo.<your-tunnel-domain>/mcp` in the same way. Those subdomain labels are the keys of `gateway.config.routes`:

```yaml
gateway:
  config:
    routes:
      docs: http://docs-mcp.internal:8080
      search: http://search-mcp.internal:8080
```